**Q: I want the effective spend limits endpoint from Python. Do I pass "effective" as the ID to `spend_limits.retrieve`?**

No. The Anthropic Python SDK gives that endpoint its own beta sub-resource, `effective`, with one method: `client.beta.organization.spend_limits.effective.list(**params)`. It calls GET /v1/organizations/spend_limits/effective and returns `SyncPageCursor[BetaSpendSummary]`.

```python
summaries = client.beta.organization.spend_limits.effective.list()
```

The item type differs from that of the parent resource. `spend_limits.retrieve(spend_limit_id)` returns one `BetaSpendLimit` and `spend_limits.list(**params)` returns a page of them, whereas `effective.list` yields `BetaSpendSummary` objects. Annotate and handle the results with that type in mind.